To learn what terms cover their use of Claude at work, a member of a Team or Enterprise organization should go to the organization's designated Primary Owner, who manages members' accounts. The terms in question come from an agreement made between the organization and Anthropic, and it is this agreement that governs use of a Claude for Work plan account.